Sometimes a hotel chain's concierge bot knows what to fetch before the conversation starts: a guest opens the pool page, so the pool rules are relevant. At other times the topic only emerges mid-chat, and Claude calls the bot's lookup tool to get the right passage. The Go developer fears that cited answers will work in only one of these flows.

Both are covered. The Claude API accepts `search_result` blocks, which hold text that the application retrieved itself, in two places: directly in a user message, or inside a tool result, the content that the application returns after a tool call. The pool rules go in the user message beside the guest's question. The mid-chat passage goes inside the lookup tool's result.

The Anthropic Go SDK names the block's struct `anthropic.SearchResultBlockParam`, and cited text comes back on each `TextBlock`'s `Citations`.